**Applying a change in an eval hill-climbing round**

Eval hill-climbing, the workflow behind `/claude-api hillclimb`, improves a Claude-powered app by repeating a cycle: run a fixed eval, read the failures, change the codebase, and run again. Each round gets its own directory, written here as `vN/` (`v1/`, `v2/` and so on). Applying the round's change follows a fixed order.

The first step depends on a setting. When `approve_each_round` is on, the user sees the diff and a one-line rationale, and the eval does not run until they say yes. A refusal still leaves a trace: it counts as a reverted round, and the user's reason goes into `change.md`.

Before the edit is made, the proposal gets a de-fluff pass. Platitudes come out, along with sentences that restate default behavior and advice that has no operational content, such as "be careful" or "think step by step". The pass happens every round, because fluff builds up one reasonable-sounding sentence at a time.

The edit itself goes into the actual files of the codebase, and its diff is saved as `vN/change.patch`, which is what makes a clean revert possible. An artifact that did not exist before has nothing to compare against, so its diff is taken against `/dev/null`.

Finally, the complete post-change artifact is copied into the round's directory. For a skill file that copy would be `vN/skill.md`; a system prompt or any other artifact under iteration is handled the same way. With the snapshot in place, someone can open round four and read exactly what it ran, with no need to replay the patches from rounds one through three.